**Q: Since we'd supply the servers, I figure Claude Code sessions in a self-hosted environment don't count against our usage. True?**

They do count. Sessions in a Claude Code self-hosted environment consume your organization's Claude Code usage the same way sessions in Anthropic-hosted environments do. Self-hosting changes where a cloud session executes, moving it from Anthropic's infrastructure to hosts inside your network, and it leaves usage consumption unchanged.

When you plan a rollout, expect the usual usage for each session, plus the work of operating your own runners, the programs that execute those sessions. Self-hosted environments are in public beta on Team and Enterprise plans and are off by default.